**What happens after deployment in the AI-native SDLC playbook? Say a production metric goes out of whack.**

The anomaly feeds back into planning. In "The AI-native SDLC playbook" on Claude Academy, a production metric that leaves its normal range becomes a new `intent.md`, and that file restarts planning. An `intent.md` is a short, version-controlled file stating what is wanted, why, and under which constraints. It is the same kind of file that becomes a requirements and design spec in one working session with Claude. The software development lifecycle (SDLC) therefore loops from production back to planning, and the course explains how that handoff works.